**Has Vega ever handled EU data residency with Claude? How long did it take?**

It has, and the work took under three weeks. One of Vega's customers needed EU data residency for GDPR, so Vega set up a dedicated control plane in Frankfurt that runs Amazon Bedrock's EU-hosted Claude models. Vega, which makes an agentic cyber defense platform, operates as a global company and needs to serve organizations with compliance, privacy and data sovereignty requirements in every region. The Frankfurt deployment was its response to that particular customer's requirement.